**Changing how long local transcripts are kept**

A Claude Enterprise organization without HIPAA readiness enabled has its captured local session content (Compliance API records of sessions on users' machines) stored for 6 years unless it chooses otherwise. It can replace that default with a finite period of greater or lesser length. A period configured for projects or artifacts leaves these sessions untouched, so the choice has to cover chats or all data. The value of the organization that ran the session is the one used. This setting is the custom conversation retention period, found in claude.ai under Organization settings, on the Data and privacy page.